**Team conventions for new Claude Managed Agents configurations**

Every new agent on this team starts from the same three rules for the prebuilt toolset.

**Rule 1: begin from the recommended baseline.** The prebuilt tools are enabled, the toolset's permission policy is `auto`, and `web_fetch` and `web_search` are disabled until a job requires one of them.

```json
{
  "type": "agent_toolset_20260401",
  "default_config": { "enabled": true, "permission_policy": { "type": "auto" } },
  "configs": [
    { "name": "web_search", "enabled": false },
    { "name": "web_fetch", "enabled": false }
  ]
}
```

`default_config` applies to all tools, and `configs` holds overrides for individual tools.

**Rule 2: justify each web tool separately.** A job that has to find pages gets `enabled: true` on `web_search`, which searches the web for information. A job that has to read a URL gets it on `web_fetch`, which fetches that URL's content. Needing one is no reason to enable the other. Where the author already knows which sites the agent will use, those sites are listed in `allowed_domains`, and under `limited` networking in the environment's `allowed_hosts` too.

**Rule 3: read the type name as a version.** In `agent_toolset_20260401`, the ending `_20260401` marks one version of a static resource. Changes to the underlying tools produce a new toolset version and leave this one as it is, so the type name tells a reviewer exactly which tools an agent receives.